**`stop_reason: "refusal"` on a Claude API message thread**

On a message thread, the Claude API beta feature that keeps a conversation on the server so later turns send only new messages, a response with `stop_reason: "refusal"` marks a point where you should stop continuing. The API might already hold the refused turn, and a continue request has no way to remove it. Begin again with a create request that omits or rephrases the turn that led to the refusal. The SDK thread helper handles this by discarding the refused turn and opening a new thread on its next turn.

```json
"thread": {"type": "create"}
```